**Universal fields in Claude Code hook JSON output**

The universal fields of a Claude Code hook's JSON output are `continue`, `stopReason`, `suppressOutput`, `systemMessage`, and `terminalSequence`. They are called universal because every hook event accepts them. Acceptance doesn't guarantee an effect, though: some events discard these fields, and some deliver `systemMessage` somewhere other than the transcript. `Notification` and `StopFailure`, for instance, discard `systemMessage` and `continue`.